Tomás built a tutoring app on the Claude API. Every call sends the same long set of instructions plus the whole chat so far, and he suspects all that repeated material is making students wait.

The Claude Cookbook notebook "Latency Optimization on the Claude API" calls the fix input token management, the first of its six latency levers. It has four parts. First, Tomás sends fewer tokens on each call. Next, he uses prompt caching so the same prefix, such as his fixed instructions at the start of the request, stops being reprocessed. He can also pre-warm the cache. Finally, message threads let him avoid resending the conversation. The notebook starts by trimming what is sent and then moves to the techniques for content that repeats from call to call.